The Usage and Cost pages in the Claude Console display token consumption and spend, and a Console organization can get similar data programmatically. The same route is open to Claude Enterprise organizations. Past usage and cost come back divided however the developer chooses: per workspace, per model, per API key, or per user or service account that sent the requests. The interface that provides these historical breakdowns is the Usage and Cost Analytics API, which is in beta.